# Decision guide: what a deployment change does to Claude for M365 history

Administrators changing how the Claude for M365 Office add-ins connect can predict the effect on locally stored chats by finding their change below.

**Keeping a third-party platform but pointing at a new connection.** Without a Claude account sign-in, history is matched to the gateway URL, Foundry resource, Google Cloud project, or AWS account. Old conversations are hidden until users return to the old connection. The hidden ones still occupy places among the 50 per app, and new conversations push out the oldest.

**Moving from a third-party platform to the Enterprise Admin Console.** Here history can follow the user. Once a member connects, conversations made through that same connection transfer to the member's Claude account at the next add-in load. Those tied to a Microsoft account wait until Office confirms that account. Conversations from any other connection stop appearing and stay on disk.

**Any other move between a Claude account sign-in and a third-party platform.** In either direction the identity changes, earlier conversations stay on disk, and the add-in cannot reach them.

**Changing organization**, such as joining or leaving a team plan. Earlier conversations are no longer listed and remain under the previous organization.

**Outlook needs separate planning.** A change of connection mode deletes nothing in Excel, PowerPoint, or Word, and a plain sign-out followed by a sign-in shows the same conversations there, since the identity is unchanged. Claude for Outlook data, however, is deleted at a sign-out or an account switch. Signing out to change a connection deletes Outlook conversations, and the member steps for the Enterprise Admin Console move ask users to sign out first, which deletes all Outlook conversations in the same storage.